**A block that looks empty still carries something**

It is tempting to treat a Claude Messages API thinking block as worthless when its text is `""`. The complete reasoning is nonetheless inside it, in encrypted form, ready for Claude to pick up in a later turn of the conversation. The carrier is the `signature` field, seen here in output from `claude-opus-5-6`:

```json
{"type": "thinking", "thinking": "", "signature": "EosnCkYICxIMMb3LzNrMu..."}
```

When continuing the conversation, send such blocks back unchanged, even the empty ones.